A security reviewer, Hana, is assessing an agent that receives Slack messages as signed POSTs from an MCP server. Her question: if every request carries a valid signature, is the receiving URL safe from strangers?

Only partly. In the MCP Events Extension (SEP-3415, created 2026-10-05, status Final), webhook deliveries are signed with an HMAC keyed by a secret the client supplies for each subscription. A valid HMAC proves that the delivery is for a subscription this endpoint originated, and not merely that it came from the server. That stops third-party deception.

It does not stop third-party flooding. An attacker can point a subscription at a victim's URL, and the victim still receives every POST. SEP-3415 closes that gap separately with mandatory endpoint verification before delivery is activated, so Hana should check for both protections.